**Which optional headers can accompany a batch lookup?**

A request that fetches a Message Batch from the Claude API may carry two optional string headers and one optional array header. The array holds values of type `AnthropicBeta` and is sent as `anthropic-beta`. The strings go in `anthropic-version` and `anthropic-workspace-id`. None of the three is marked as required on Retrieve a Message Batch, the beta-reference endpoint at `GET /v1/messages/batches/{message_batch_id}`.